What project was a given `CLAUDE.md` file written for? Which of its instructions earn their place, and which ones were taken out, and why? Those are the questions answered by the commentary attached to every real `CLAUDE.md` file shared by team members in the GitHub repository anthropics/claude-code-playground. A reader finds the files and their commentary together under `claude-code/claude-md/`.